`include_inherited = true` makes the `anthropic_beta_claude_tag_slack_channel` data source return the settings that apply after inheritance in place of the ones stored on the channel. With that argument set, `settings.enabled` tells you whether Claude is on in the Slack channel.

```hcl
include_inherited = true
```

This check is useful before removing a channel with Terraform, because the Claude Tag API normally refuses to remove one where Claude is on and returns `slack_channel_enabled`. The API is in beta and serves Claude Enterprise organizations only.